`claude_in_chrome` is the `product_surface` product identifier on Compliance API local sessions from Claude in Chrome's classic side panel and scheduled shortcuts, which run on the user's machine. Claude Enterprise organizations retrieve them from `/v1/compliance/apps/sessions/local`, with coverage in beta. The value does not account for every Claude in Chrome conversation, because a conversation can instead be a remote session or a chat.